A developer leaving an earlier Claude version may first be undecided between Claude Sonnet 5.6 and Claude Opus 5.6, and may later need precise details of the Claude API. These are two needs with two Claude Platform references. Performance comparisons, which bear on the first, are in the Models overview. Detailed specifications, which bear on the second, are in the API overview.